**Q: Someone mentioned a hackathon project where you can "poll" a fake San Francisco. What is that?**

That is Sim Francisco, which placed second at the Claude Opus 4.8 Build Day hackathon. It is a digital twin, meaning a working model, of San Francisco's population. The model holds 10,000 synthetic residents drawn from US Census data, and each one has their own demographics, personal history and worldview. The residents are placed on a map of the city and react to the news in real time. When you ask the city a question, Sim Francisco polls the whole synthetic electorate, neighborhood by neighborhood. Tanmayi Priya Dasari and Tejas Prabhune built it.